When a contract's value determines who approves it, an invented figure does not stay contained. It carries through into the approval call, where a review should not be guessing. For that reason Claude is told never to assume a contract value silently and then route the agreement on that assumed number. The rule is part of the dollar-value handling in Step 1 (Orient) of vendor-agreement-review, a skill in Anthropic's commercial-legal plugin.